**Claude chat and Cowork through Claude for Enterprise**

Claude chat and Cowork, when used through Claude for Enterprise, already operate with standard retention. Teams on these surfaces therefore get access to covered models as they become available. Covered models are Mythos-class models and similarly capable future models that Anthropic designates, and their prompts and outputs are retained for 30 days under a policy effective June 9, 2026.